**What goes into the cost of an editing request**

*First time using tools on the Claude API. If I attach the text editor tool to a request, what do I add up to get the price?*

Start with the request's input and output tokens, priced at the standard rates of the Claude model you chose. The text editor tool follows the same pricing structure as other tools used with Claude.

Then add the tool's own overhead, a number of additional input tokens on top of the base tokens. For `text_editor_20250728`, that is 974 tokens on Claude 4.7 and later models and on Claude Mythos Preview, and 745 tokens on Claude 4.6 and earlier models. If the request includes other tools, count their additional tokens as well.